Restricting `web_search` and `web_fetch` by domain on a self-hosted Claude Managed Agents server means choosing between an allowlist and a blocklist, since the two aren't to be set together. To keep every agent away from particular domains, name them in `web_tools.blocked_domains` (`CMA_WEB_TOOLS__BLOCKED_DOMAINS`). To confine agents to a fixed group of domains, with subdomains included under each entry, use `web_tools.allowed_domains` (`CMA_WEB_TOOLS__ALLOWED_DOMAINS`) instead.